# Support Reply: "Do We Have to Rewrite Our Session Code to Self-Host?"

Hi Priya,

Your session-creation code for memory stores can stay as it is. In Claude Managed Agents, a memory store holds the lasting copy of an agent's memories, and you attach one the same way on a self-hosted environment as on a cloud environment: list it in `resources` when you create the session. Your Go services spell that field `Resources`, as C# code does. A session accepts up to 8 stores.

The change is on the machine side. In the cloud, Anthropic's infrastructure puts each store into the sandbox. Once you self-host, your worker takes over that job. It downloads every attached store and syncs the agent's changes back.

That makes the worker the thing to check:

1. **It has to be able to mount stores.** The `ant` CLI does so in version 1.33.0 or later. The other option is `EnvironmentWorker`, available in the Python, TypeScript, and Go SDKs.
2. **It needs the work item's secret.** A work item is what the worker claims in order to serve a session. You mentioned that your scheduler starts the workers. Since your own code does the launching, that code must forward the work item's secret to the worker.

You also asked about release status and retention. The feature is in beta on the Claude API under the beta header `managed-agents-2026-04-01`. It is not eligible for zero data retention (ZDR), with one exception: self-hosted Managed Agents under Legacy ZDR. Sessions are stateful resources, and their transcripts persist until you delete them.

Best,
Tomas